What happens to the tool definitions that Claude searches through on a `/v1/messages` call? Anthropic runs the search server-side, in memory, separately for each call, and stores nothing afterwards. The feature qualifies for zero data retention, although Covered Models are subject to restrictions, and it is not eligible for HIPAA. These data handling terms describe the Claude API tool search tool, used for discovering tools on demand.